A launch checklist for a software vendor's internal code-review bot has a blank line labeled "before first request." The team wants a readable record of the bot's requests from day one, including the earliest ones.

The bot's workspace on Claude Platform on AWS uses Enterprise Frontier Safeguards (EFS, in beta), which sends Transcripts to the company's bucket for the team to read. The item for that blank line is to confirm that the Compliance API, which records the organization's activity, is on. It has to be on before requests are sent and remain on afterward. Any request sent while it's off might have no Transcript, and turning it on later might not supply one.

The **Compliance API** toggle is on the Compliance page in the Claude Console. Anyone midway through EFS setup should open that page in another tab and leave the unsaved Data retention page in place.